Paris, Dubai, New York and Berlin are the example cities given for expert-guided tours on one plugin page in the Claude marketplace on claude.com. That page presents the tours as offering "insider access and flexible booking options" and indicates that the four cities are not the full list. The plugin being advertised there is GetYourGuide, which can be added to Claude.